**Q: A teammate insists we tick every metric in `/claude-api build-eval`, cost included, because the runner only captures what's selected. Is he right about cost?**

He isn't. In the `/claude-api build-eval` workflow, the side-channel metrics you select (extras such as output length, latency or cost) are stored as `perf_fields` in `_state.json`, and that list only controls what is displayed as columns in the report (full viewer) and in hillclimb's status table.

The eval runner records `model` and `usage` for every case regardless of the selection. Because both are always saved, `cost_usd` can be added later if you change your mind. Pick the metrics that matter for your Claude app's flow now, and leave cost out of the display if nobody needs to see it yet.